**Q: If I recall correctly, 10K Advisors is the Claude partner that was founded in 2011 and builds trading platforms. Yes?**

That description fits 28Stone Consulting. According to the Claude marketplace's Service partners page, 28Stone was founded in 2011 and builds custom software for capital markets and financial services, including electronic and hybrid trading platforms and legacy system modernization. 10K Advisors is a Claude and Salesforce consultancy founded in 2016. Both are Select-tier partners. So is Accedia, a European AI and custom software development company founded in 2012, which cites clients across 20 countries on 5 continents.